During a meeting, a quality manager challenges a figure on the morning page and wants to trace where it came from and whether Claude rounded it.

In the Claude for Manufacturing plugin, the morning-plant-pulse skill uses a compute engine, `pulse_compute.py`, that writes three files:

- `figures.csv` has one row per number with its filter.
- `pulse_model.json` holds everything the page shows, already computed.
- `day_records.json` holds one day record per covered day.

The skill tells Claude to build the page from `pulse_model.json`, quote `figures.csv`, and never recompute, retype or round a number it holds. Claude keeps judgment over four things: the wording, which exceptions are significant, the reschedule move and the publish. The quality manager can look up the disputed number's row in `figures.csv` and see the filter behind it.